Amara, a business development analyst at an advisory firm, mostly needs to pull information up: a prospect's place in the sales process, a meeting, a recurring to-do. She asks what Claude can fetch from the firm's client system.

Her firm uses Wealthbox, a CRM (customer relationship management system) built for financial advisors and wealth management firms. In the Claude marketplace, the Wealthbox connector lists tools for retrieving records that include:

- GetContact
- GetCustomFieldValue
- GetCustomObject
- GetCustomObjectType
- GetEvent
- GetMeeting
- GetNote
- GetOpportunity
- GetOpportunityPipeline
- GetOpportunityStage
- GetProject
- GetRepeatingTask

Three of these twelve concern opportunities: GetOpportunity, GetOpportunityPipeline and GetOpportunityStage. Another three concern a firm's custom data: GetCustomFieldValue, GetCustomObject and GetCustomObjectType. For Amara's other needs, the matching names are GetMeeting and GetRepeatingTask.